**`options.resume` in `query()`**

`options.resume` is the setting of the TypeScript Agent SDK's `query()` API, also called V1, that continues a saved session. Its value is the session ID, which code reads earlier from `msg.session_id` on a received message.

```typescript
import { query } from "@anthropic-ai/claude-agent-sdk";

const resumedQuery = query({
  prompt: "What number did I ask you to remember?",
  options: {
    model: "claude-opus-4-7",
    resume: sessionId
  }
});
```

It is the supported replacement for `unstable_v2_resumeSession`, the V2 session function that shipped through Agent SDK 0.2.x and was removed in 0.3.142.